**Q: When a user needs hands-on help, do I have to switch out of Claude to start a remote session in LogMeIn Resolve?**

Not according to the listing for the LogMeIn Resolve connector in the Claude marketplace. It says a technician can set up a remote support session and send the invitation without leaving the conversation, which it presents as a way to start remote support faster. The connector's tools include `close_remote_support_session`. Session actions are one of the categories that the listing says are for the user to approve, alongside creates and updates. The connector acts on behalf of the signed-in technician, within that person's existing Resolve permissions, and it requires a LogMeIn Resolve account.